Who is using AI, which data it touches, and what agents are able to do: Anthropic argues that the best security teams have full visibility into all three. According to Anthropic, such teams lead the AI rollout rather than block it. The company makes this argument in describing "Enterprise Readiness: A CISO's Guide to Deploying Claude," its on-demand webinar on enterprise deployment.